The `system/init` event in `claude -p` or the Agent SDK shows whether Claude Code's `web-fetch` subagent, which reads web pages for Claude, is in use. The sign is a combination: `agents` lists `web-fetch`, and `tools` doesn't list `WebFetch`. After the subagent is turned off, `tools` lists `WebFetch` again, and `agents` still lists `web-fetch`.